"When a call doesn't match", in Strict tool use, and "A strict tool call is missing or cut off", in Troubleshooting structured outputs, both cover only models later than Claude 5.5. For Claude Mythos Preview and models versioned 5.5 or lower, two pieces of this Claude API guidance remain valid. The Strict tool use warning about when to run tool calls applies to all models, and the troubleshooting advice to run tools only at `tool_use` holds for earlier models too.